**I'm writing error handling for service account creation. Is there anything endpoint-specific to catch, and where do I read the code?**

One error code is listed specifically for the Claude API's beta Create Service Account endpoint (`POST /v1/organizations/service_accounts`): `sandbox_egress_restricted`, which comes with HTTP status 403. Read it from `error.details.error_code` in the response body. Like any method, the endpoint can also return the API's general HTTP errors, so checking that field tells you whether a given 403 is this particular case. Handle HTTP 409 as well, which is what you get when the `name` you submit duplicates one already used in the organization.